**Signing in again after a Claude Desktop on 3P copy**

A copy is one of two ways to move a user's Claude Desktop on third-party (3P) data to a new device: an administrator copies the application-data directory and related folders to the same paths. Once the copy is done, the user has three connection steps to take. They sign in to the inference provider if the app asks. They reconnect each connector. They also enter the provider API key again, but only if they had saved that key in the in-app configuration window.